**`C:\Program Files` and Claude Code helper scripts on Windows**

`C:\Program Files` is where an Enterprise Admin Console helper script must be installed for Claude Code in the terminal to run it on Windows. The rule covers the **Helper script**, the **OTLP headers helper script**, and any file that an argument names. `C:\Program Files (x86)` is not accepted. Give the full path of each file. Claude Code checks only where the files are, so keep the default permissions on that folder. These conditions apply when the organization manages Claude Code from the console.